It makes no difference to exposure whether you or the setup component generated the certificate authority (CA) key for a Claude Enterprise MCP tunnel on Kubernetes. Once that key is deployed, permission to read Secrets in the install's namespace is enough to obtain it. A CA made by setup sits beside the server certificate in the Secret `mcp-tunnel` (the "Setup token" option), and a CA that you supplied sits in the Secret `tunnel-ca` (the "Your own CA" option).